**Q: How did the Files API and the code execution tool relate when Anthropic first shipped them? Separate products, or meant to work together?**

They were two features that launched in beta on the same day, May 22, 2025, and they connected. The Files API let you upload files and then reference them in two places: the Messages API and the code execution tool. The code execution tool, in that first version, let Claude run Python code in a secure, sandboxed environment. An uploaded file could therefore be referenced from the tool that ran Claude's Python.

The Python-only scope was later replaced: v2 of the code execution tool launched in beta on September 2, 2025, with Bash command execution and direct file manipulation.